The Organization Admin role is required in every organization that is already linked in the Verification Portal, Anthropic's site for applying to programs, before someone can apply for Enterprise Frontier Safeguards (EFS, in beta). This holds on Claude Platform, Claude Platform on AWS, and Claude Models on Google Cloud (Anthropic managed). Claude Platform adds two more conditions: the sign-in must use a work email address on the company's domain, and an individual account can't apply.